**Q: I dumped every event from a Claude Managed Agents session, and after the workflow run ended the agent started summarizing with nothing visible prompting it. I also can't find what each thread returned. Did I lose events?**

Probably nothing is missing, because neither item is ever an event. In Managed Agents (beta), after `workflow_run.status_ended` the server sends the agent an *ending notice*, and the agent takes a turn on it. The turn's events appear, but the notice is not on any stream. Likewise, no event records the result that a run's thread hands to its workflow. Code that waits for an `agent.thread_message_received` from the run is waiting for the wrong thing. Track `workflow_run.status_ended` for the run's end, then read the agent's turn that follows.